**Listing and moving shared space channels in Zoom Team Chat**

Finding out which channels a shared space has, and moving shared space channels, are both done on the same Zoom Team Chat API path, with a different HTTP method for each job.

```
GET   /chat/spaces/{spaceId}/channels
PATCH /chat/spaces/{spaceId}/channels
```

Listing is the GET request, whose operation ID in the Zoom plugin's Team Chat reference is `listSharedSpaceChannels`. Moving is the PATCH request, identified there as `updateSharedSpaceChannels`.